Artifacts, as Anthropic describes them for Claude for Legal, are interactive tools that teams can use and share in Claude; trackers and dashboards are two examples. Anthropic's legal gallery, introduced on October 28, 2026, collects artifacts built for particular legal tasks. Among those tasks are reviewing a stack of contracts, tracking regulatory changes, and taking in legal requests from the business.